**Onboarding note for a developer joining a Claude support chat project**

Welcome to the team. We are following Anthropic's customer support agent guide for Claude Platform in Python. The chatbot it builds answers product questions, stays on topic, and generates quotes through tool use, which is how Claude asks for an external API to be called on a customer's behalf.

**Set up your environment**

1. Confirm that your Python version is 3.10 or later.
2. Set your Claude API key as the `ANTHROPIC_API_KEY` environment variable.
3. Install the packages:

```bash
pip install anthropic streamlit python-dotenv
```

**Why we are automating part of support**

Much of our queue consists of similar questions asked again and again. Claude handles that kind of volume efficiently, which leaves our human agents free for more complex issues. Other questions need facts from several places. An agent might have to research or consult multiple sources, whereas Claude can quickly retrieve, process and combine information from vast knowledge bases.

**Why we chose Claude over other LLMs**

Two considerations applied to us. We prioritize natural, nuanced conversation, and Claude's language understanding allows context-aware chats that feel more human-like. We also often receive complex, open-ended queries. Claude can take on a wide range of topics and inquiries without generating scripted responses, so you will not be asked to program extensive permutations of the ways a customer might phrase a request.

Once the installation succeeds and your key is set, ask for the team's task list and read it before you write any prompts.